**Two rules for `path_prefix`**

`path_prefix` narrows a list of memories to one directory of a Claude Managed Agents memory store (beta). First, the value must end with `/`. Second, matching works on whole path segments, so `path_prefix=/notes/` includes `/notes/todo.md` and leaves out `/notes-archive/todo.md`. In the Python SDK:

```python
page = client.beta.memory_stores.memories.list(
    store.id,
    path_prefix="/notes/",
)
```